A geologist's Claude Science chat in Claude has grown to dozens of messages, full of false starts and abandoned plots. A teammate preparing slides needs only the final depth-profile figure, and the geologist is about to send a screenshot so that nobody has to wade through the rest.

Claude Science has two ways to share. Sharing the chat gives teammates a view-only copy of the whole conversation so far, which is more than this teammate needs. The other option is to share a single result without sharing the chat. That second option fits here, and the geologist shares just the figure.